**Q: Added a new identity provider to our Claude parent org. It has a name and nothing else. How do I link it to our SSO app?**

Open the new identity provider and select "Configure SSO". In the setup portal, connect your SAML or OIDC application. If you use directory sync, which syncs users and groups through SCIM, also select "Set up directory sync" and connect SCIM in the setup portal. That second step applies only when you use directory sync. Parent owners and admins handle both steps, since they manage identity providers. Connecting more than one identity provider is a beta capability for parent organizations enrolled in Claude centralized management, on Enterprise plans and Claude Platform.